Keyword rules have stopped working for Amara, a property manager: a tenant's message about a burst pipe never says "urgent", and her list of words keeps growing. The email-agent demo in Anthropic's claude-agent-sdk-demos repository offers a different approach in its example listener `smart-classifier.ts`. A listener is a TypeScript script that runs on an event, and this one (id `smart_classifier`, name "AI Email Classifier", `event: "email_received"`) uses Claude to classify and categorize incoming emails. Its prompt contains the sender, the subject and only the first 500 characters of the body. Text further down a long message isn't part of the prompt, so Claude doesn't see it in this example.

```typescript
export const config: ListenerConfig = {
  id: "smart_classifier",
  name: "AI Email Classifier",
  enabled: true,
  event: "email_received"
};

// start of the prompt built in the handler
const prompt = `Classify this email and suggest actions:

From: ${email.from}
Subject: ${email.subject}
Body: ${email.body.substring(0, 500)}`;
```